`"type": "custom"` marks an entry in a Claude Managed Agents agent's `tools` as one that your application runs. The entry also carries `name`, `description`, a JSON Schema in `input_schema`, and a `permission_policy`. A 400 comes back if the name starts with `mcp__` or `ant__`, or equals the name of a built-in agent tool such as `bash`.

```json
{
  "type": "custom",
  "name": "get_weather",
  "description": "Fetch current weather for a city.",
  "input_schema": {
    "type": "object",
    "properties": {
      "city": { "type": "string", "description": "City name" }
    },
    "required": ["city"]
  },
  "permission_policy": { "type": "auto" }
}
```